# Worked example: from a comps table to a pitch deck in one conversation

Anthropic illustrated shared context in Claude for Excel and Claude for PowerPoint with a financial analyst. Shared context means that the two add-ins hold the full conversation across all open files, so whatever Claude does in one application takes account of what is going on in the other.

The analyst's sequence runs as follows:

1. **Gather the data.** Comparable company financials are pulled from an open workbook and from other data sources.
2. **Build the analysis.** A trading comps table is built out in Excel.
3. **Move the result to slides.** The valuation summary is dropped into the pitch deck.
4. **Report.** The email to the MD (managing director) is drafted.

All four steps happen without switching tabs or re-explaining the dataset. According to Anthropic, cutting the back-and-forth across tools "is the crux of getting to a finished deliverable faster."

The sequence rests on Claude passing context across multiple Excel and PowerPoint files in one continuous conversation. Anthropic lists the activities this covers: reading cell values, writing formulas, merging data sets, editing slides, and carrying the user's conversation across open files.

For the presentation-layer work that follows an analysis, Claude for PowerPoint ships with preloaded starter skills, which are saved workflows run as one-click actions. One reviews an investment banking deck for number consistency, data-narrative alignment, and language polish. Another updates an existing deck with new information or additional data. A third builds competitive landscape decks, including market positioning and peer deep-dives.